Several Messages API requests can be submitted together as a Message Batch without changing their shape. Put each request's usual fields, such as `model`, `max_tokens` and `messages`, under `params`, and label the request with a `custom_id`. In the Anthropic TypeScript SDK, the resulting array is passed as `requests` to `client.messages.batches.create()`:

```typescript
const batch = await client.messages.batches.create({
  requests: [
    {
      custom_id: "my-first-request",
      params: { model: "claude-opus-5-6", max_tokens: 1024, messages: [{ role: "user", content: "Hello, world" }] }
    },
    {
      custom_id: "my-second-request",
      params: { model: "claude-opus-5-6", max_tokens: 1024, messages: [{ role: "user", content: "Hi again, friend" }] }
    }
  ]
});
```